**Opening a server's link in an MCP client**

An MCP client that is asked to send its user to a URL has four obligations. It needs the user's explicit consent before opening the URL, it has to show the target domain clearly, and it has to validate the URL against Server-Side Request Forgery (SSRF). The browser context it uses must be a secure one that prevents inspection of user inputs. These are the client implementation requirements for URL mode elicitation in Model Context Protocol proposal SEP-1036 (created 2025-07-22), a Final proposal kept as a historical record of the accepted design.